**Runbook: restoring a Ruby client's sign-in from inside a Claude Code session**

Use this procedure when a Ruby program built on the `anthropic` gem (through at least version 2.22.0) gets a 401 from the Claude API while you are working in Claude Code.

**Step 1: establish which credential is in play.** `Anthropic::Client.new` with no arguments picks up `ANTHROPIC_API_KEY`, `ANTHROPIC_AUTH_TOKEN` or a profile from `ant auth login`, the sign-in command of the `ant` CLI. The steps below concern that last case. (When a key is used and it isn't scoped to one workspace, every `create` must include `workspace_id: "wrkspc_..."`.)

**Step 2: read the expiry.** `ant auth status` shows an `expires` time. The gem reads the sign-in and never renews it, so calls start failing with a 401 once that time is past.

**Step 3: leave the client code alone.** The sign-in itself is still good. Swapping in an API key is the wrong repair, and the `api_key:` argument is meant only for injecting a specific key.

**Step 4: renew it yourself.** Type this at the Claude Code prompt:

```
! ant models list
```

Do not have Claude Code run the command on your behalf. With the Bash sandbox on, its run has no way to save the new token, and you may be forced to sign in again.

**Step 5: if renewal fails, sign in afresh**, also from the prompt:

```
! ant auth login
```

**Step 6: if the 401 persists, compare folders.** The `ant` CLI and the gem may be reading different locations. `XDG_CONFIG_HOME` is the variable to check.